A real estate agent who is not technical wants Claude to handle some calls for her, but she dreads the usual setup where a long secret string has to be copied from one dashboard into another. She also has no account with the voice provider yet.

Connecting the Speko plugin avoids that step. Speko's listing says users sign in once with OAuth, a sign-in method that grants access through a login screen, and that there are no API keys to paste. If she has no Speko account, she can create one during the same flow, because Google or GitHub sign-up works there. She chooses "Add to Claude" on the Speko listing, signs up with her Google account, and the connection is done after that single sign-in.